**Q: Our Zoom CoBrowse SDK app keeps its session-to-PIN table in memory and checks it before launching the agent desk. We're debugging error 30308. Does that design matter?**

It does. Among its fixes for agent desk error `30308`, which means that the pincode is not found, the troubleshooting guide in the cobrowse-sdk skill of the Zoom plugin for Claude addresses apps that restart or use in-memory state. For those apps it offers two alternatives. One is to persist the session/PIN mapping. The other is to avoid strict local PIN gating for desk launch, meaning that your own app does not strictly require a PIN to pass its local check before it launches the Zoom-hosted agent desk.